A dynamic workflow in Claude Code, a JavaScript script that Claude writes to orchestrate many subagents, can be modeled on an orchestrator that already exists in another form. Examples of such orchestrators are a folder of subagent prompts or a skill that fans work out. Point Claude at the existing setup and ask for a workflow that does the same thing. Dynamic workflows need a paid plan, Anthropic API access, Amazon Bedrock, Google Cloud's Agent Platform, or Microsoft Foundry, and on Pro they are turned on from the Dynamic workflows row in `/config`.